Microsoft Foundry deployments hosted on Anthropic support every version of Claude's web fetch tool through the Messages API: `web_fetch_20250910`, `web_fetch_20260209`, `web_fetch_20260309` and `web_fetch_20260318`. Foundry deployments hosted on Azure differ, because they are limited to `web_fetch_20250910`. An Anthropic-hosted deployment can therefore use the latest version, which adds response inclusion control and supports dynamic filtering, where Claude filters fetched content with code. Dynamic filtering is available with Claude 4.6 and later models and Claude Mythos Preview.

```json
{"type": "web_fetch_20260318", "name": "web_fetch"}
```